Saved chats in a data-science notebook assistant were started on four models over time: Claude Opus 5, Claude Opus 5.5, Claude Opus 5.6, and Claude Sonnet 5.5. The developer wants to continue all of them on one Sonnet model and asks which ones would keep the reasoning built up so far.

Earlier reasoning travels in thinking blocks, so the answer depends on which blocks the new model can read. Claude Sonnet 5.6 reads blocks from Claude Opus 5.5 and Claude Opus 5, which Claude Sonnet 5.5 can't read. That makes Claude Sonnet 5.6 the better destination for those chats.

Moving to Claude Sonnet 5.6, the chats from Claude Opus 5, Claude Opus 5.5, and Claude Sonnet 5.5 keep their reasoning. The chats from Claude Opus 5.6 are the exception: a conversation that moves from that model doesn't keep it.